# Case Study: Replacing One Long Loop in a Market Survey Agent

A product team used a single Claude Managed Agents (beta) agent to look into eight competing products and summarize them. Everything ran in one long single-threaded loop, and the fetched pages piled up in one context.

Two traits of the job pointed to a multiagent session, in which a coordinator agent delegates to subagents. The work divided into independent pieces, and the reading for a single product could fill a context on its own. Either trait is sufficient reason to switch.

The team gave the agent a roster (its list of delegates) containing only itself, using the Python SDK:

```python
agent = client.beta.agents.create(
    name="Market surveyor",
    description="Surveys products. A copy can own one product.",
    model="claude-opus-5-6",
    system="Delegate each product to a copy of yourself, then verify and combine the reports. When a request needs dozens of sources read, start a workflow run that reads them in parallel and combines the findings.",
    tools=[{"type": "agent_toolset_20260401",
            "default_config": {"permission_policy": {"type": "auto"}},
            "configs": [{"name": n, "enabled": True} for n in ("web_fetch", "web_search")]}],
    multiagent={"type": "multiagent_20261001",
                "subagents": {"type": "enabled", "predefined_agents": [{"type": "self"}]},
                "workflows": {"type": "enabled"}},
)
```

Each product now gets a parallel thread with a fresh context window in the same container, and the coordinator receives only the reports, so its own context stays small.

Dynamic workflows are enabled too, and the last `system` sentence says when to start a workflow run. A run copes with very many pieces, such as hundreds of documents, better than a roster does.

The client needed no orchestration code. Delegation tools reach the coordinator automatically, it decides when to use them, and the application still opens one session and reads one stream. No header was added either, since the SDK sends `managed-agents-2026-04-01` on these agent and session calls.